**Agent Skill `description` field: summary or usage trigger?**

Both. The `description` in the YAML frontmatter of `SKILL.md` should say what the Agent Skill does and also when to use it. It is one of two required frontmatter fields, the other being `name`, and it has three hard constraints: it must be non-empty, it can hold at most 1,024 characters, and it cannot contain XML tags.

A description that covers both parts could read:

```yaml
description: Extracts text from PDF files. Use when a request involves reading the text of a PDF.
```

The first sentence gives the function and the second gives the occasion. If your draft runs past 1,024 characters, shorten it while keeping those two parts.